**Picking a five-minute or one-hour prompt cache in Claude Code**

Five minutes and one hour are the two prompt cache lifetimes you can choose for Claude Code's main conversation, meaning its interactive, `-p`, and SDK turns along with the helpers running inline beside them. One-hour cache writes are billed by the API at a higher rate. In Claude Code v2.1.242 or later, write the choice as `5m` or `1h` (no other value is accepted) in the environment variable `CLAUDE_CODE_PROMPT_CACHE_TTL`:

```json
{
  "env": {
    "CLAUDE_CODE_PROMPT_CACHE_TTL": "5m"
  }
}
```